An application built on the Model Context Protocol (MCP) should give people a clear interface for reviewing and authorizing activities. The people using it must keep control over which data gets shared and which actions get taken, and every data access and operation needs their understanding and explicit consent. MCP states these expectations in the security principle titled User Consent and Control.